Two developers at an astronomy-club app want to experiment with a preview capability. One will start and stop the experiments, and the other only wants to watch their status.

The capability is Dreams, a research preview feature, so they must request access first. On Claude Models on Google Cloud (Anthropic managed), the predefined Google Cloud IAM roles fit their split. The first developer gets `roles/claude.user`, which, like `roles/claude.admin`, includes the three write permissions:

- `dreams.create` for `POST /v1/dreams`
- `dreams.cancel` for `POST /v1/dreams/{dream_id}/cancel`
- `dreams.archive` for `POST /v1/dreams/{dream_id}/archive`

The second gets `roles/claude.viewer`, whose only Dreams permissions are `dreams.list` (`GET /v1/dreams`) and `dreams.get` (`GET /v1/dreams/{dream_id}`). If the watcher tries to cancel a dream, Google Cloud returns HTTP 403.